**Does the Claude Cookbooks repo ship any Claude Code shortcuts for checking my work?**

It includes three slash commands, and they work both in Claude Code during local development and in GitHub Actions CI. `/link-review` validates links in markdown files and notebooks. `/model-check` verifies that Claude model usage is current. `/notebook-review` performs a comprehensive quality check on a notebook. You type them in Claude Code, adding a file path where it applies:

```bash
/notebook-review skills/my-notebook.ipynb
/model-check
/link-review README.md
```

These examples come from the CONTRIBUTING.md of anthropics/claude-cookbooks, which shows `/notebook-review` pointed at a notebook, `/link-review` pointed at `README.md`, and `/model-check` run with no argument.